A fitness studio's developer built a Linux bot that counts attendees in live online classes, and the count keeps including the bot itself.

The fix is choosing the right list. In the Zoom Video SDK for Linux, as documented by the Zoom plugin in Anthropic's knowledge-work-plugins repository, the session object `IZoomVideoSDKSession` returns users through three methods. `getMyself()` returns the current user. `getAllUsers()` returns all users, including self. `getRemoteUsers()` returns remote users only, excluding self. The last two return an `IVideoSDKVector<IZoomVideoSDKUser*>*`.

```cpp
IZoomVideoSDKSession* session = video_sdk_obj->getSessionInfo();

IZoomVideoSDKUser* myself = session->getMyself();
IVideoSDKVector<IZoomVideoSDKUser*>* all = session->getAllUsers();
IVideoSDKVector<IZoomVideoSDKUser*>* remote = session->getRemoteUsers();
```

Since the bot is the current user, it appears in `getAllUsers()`. Counting the result of `getRemoteUsers()` leaves it out.